Kofi writes product announcements, and he keeps a note on his desktop containing the company's style rules and approved taglines. He pastes the whole note into Claude at the start of every chat, and when he forgets, the draft drifts off brand.

A Claude project replaces the note. A project keeps the files and instructions he reuses in one place, and each chat he starts there uses them. If Kofi creates a project for his brand and adds the brand guidelines and approved lines, chats in that project include them without any pasting. He does need to start his new launch chats inside the project.

The brand isn't the only possible scope. Kofi could also make a project for a single launch, or for a long-running campaign with its own files.